**Finding out who belongs to a Claude Enterprise group**

Checking the membership of a particular RBAC Group in a Claude Enterprise tenant takes a GET request to the Claude API. The caller fills in the group's ID where the path shows `{rbac_group_id}` and ends the path with the `members` segment. Among the beta organization endpoints, this operation carries the name List RBAC Group Members.

```
GET /v1/organizations/rbac_groups/{rbac_group_id}/members
```